Model deprecations is the part of the Claude Platform documentation that lists lifecycle status and retirement commitments. Its coverage extends to every Claude model, Claude Haiku 5.5 included. Claude Haiku 5.5 shows what those two items look like: its status is Active (latest), and its retirement commitment is a date not sooner than October 7, 2027.